Skills, in Anthropic's Claude products, are folders that contain instructions, scripts and resources. According to Anthropic's March 5, 2026 guide "Skills explained," Claude discovers these folders and loads them dynamically when they are relevant to the task at hand. The guide likens them to "specialized training manuals" that give Claude expertise in specific domains, with examples ranging from working with Excel spreadsheets to following an organization's brand guidelines.